**Keeping a growing, multi-service tool library clear for Claude**

A set of tools covering GitHub, Slack and other services or resources needs names that show where each tool belongs. Put the service first: a tool that lists GitHub pull requests becomes `github_list_prs`, and one that sends a Slack message becomes `slack_send_message`. Claude's choice among tools then stays unambiguous as more are added, which matters even more with tool search. This naming convention for Claude API tools is called namespacing.